**Q: I'm reading through the files of Anthropic's marketing plugin and keep seeing things like `~~marketing automation`. What's with the two tildes?**

That is a placeholder. The marketing plugin in Anthropic's GitHub repository anthropics/knowledge-work-plugins writes `~~category` in its plugin files to stand for whatever tool the user has connected in that category. A reference to `~~marketing automation` therefore names a kind of tool. Depending on what you connect, it might mean HubSpot, Marketo, or any other marketing platform that has an MCP server. The plugin is primarily designed for Cowork, Anthropic's agentic desktop application, and also works in Claude Code. Its `CONNECTORS.md` file explains the placeholder convention and lists the placeholder for each category.